Eleven tools make up the Claude marketplace connection to Scribe. Going by their names, listing teams falls to `list_teams`, listing team folders to `list_team_folders`, and sending feedback to Scribe to `send_feedback_to_scribe`. These three, together with eight document and activity tools, form the full tool list of Scribe MCP.